Over-filtering is one of the common pitfalls named in the Prospector usage guide of the Common Room plugin, a partner-built plugin in the GitHub repository anthropics/knowledge-work-plugins. The guide ties it to a specific number: if a prospecting search returns fewer than 5 results, Claude is told to suggest that the user relax one criterion.